Programmatic Tool Calling (PTC) on the Claude API substantially reduces end-to-end latency for tasks that involve multiple tool calls. The saving comes from where the calls originate. Under PTC, Claude writes code that invokes the tools within the Code Execution environment, so the invocations run from that code and do not each need a round-trip through the model. The latency benefit applies to multi-call work, such as an expense analysis that fetches records for every employee in a department.